**I deleted a memory store full of memories and my Claude Managed Agents webhook endpoint got exactly one event. I expected a deletion notice per memory. Did the rest get lost?**

Nothing was lost. In Claude Managed Agents webhooks (beta), individual memories and memory versions emit no webhook events at all. Deleting a store does cascade to the memories and memory versions inside it, but the single `memory_store.deleted` event is the whole signal for that cascade.

Handle this event differently from most others. The usual pattern is to take the ID from a webhook and fetch the object with a `GET` call, but after a deletion there is no object left to fetch. Treat `memory_store.deleted` itself as final, and consider the store's memories and versions gone along with it.